Some output from Anthropic's Small Business plugin is written to be moved into another tool: a job post, an email draft, an SEO fix. For that text, an artifact page shows the content in a `<pre>` element beside a Copy button. Copying relies on the browser's Clipboard API, which the sandbox may block, so a manual-select fallback is included, and the plugin's artifact style guide warns that the behavior must be tested rather than assumed. The component providing all this is the copy block, class `.copy-block`.